**Dashboard spec: monitoring Claude fast mode quota**

Fast mode is the Claude Platform setting (`speed: "fast"` in the Messages API) that generates output faster at premium pricing. It has a dedicated rate limit, counted apart from standard rate limits, so it gets its own dashboard.

*Panel 1: input tokens.* Record these response headers:

- `anthropic-fast-input-tokens-limit`: the most fast mode input tokens allowed per minute
- `anthropic-fast-input-tokens-remaining`: how many are left
- `anthropic-fast-input-tokens-reset`: the time the input limit resets

*Panel 2: output tokens.* The matching trio covers the output side:

- `anthropic-fast-output-tokens-limit`: the per-minute ceiling on fast mode output tokens
- `anthropic-fast-output-tokens-remaining`: the output tokens still available
- `anthropic-fast-output-tokens-reset`: the time the output limit resets

*Panel 3: `429` errors.* Plot these beside the two `remaining` values. Exceeding the fast mode rate limit yields a `429` whose `retry-after` header says when capacity is available. Fast mode also has ramp limits, which react to a sharp rise in fast mode usage and can return `429` while the organization is still under its rate limit. Errors that coincide with healthy `remaining` values and a traffic jump fit that second cause.

*Grouping rule.* Wherever both Claude Opus 5.6 and Claude Opus 5.5 have fast mode, they draw on one shared fast mode rate limit. Chart their traffic together on such platforms.

*Out of scope.* For Claude Models on Google Cloud (Google managed), rate limits and quotas are handled by Google Cloud.

*Cross-check.* The organization's fast mode limits are displayed on the Rate limits page of the Claude Console, at platform.claude.com/spending/rate-limits.